**Anthropic Terraform provider 0.4.0: `safeguards_storage` and Google Cloud**

Anthropic Terraform provider 0.4.0, released 2026-12-18, added `none` as a value of a Workspace's `safeguards_storage`, for zero data retention. The same release let workspaces and telemetry destinations be managed on Google Cloud. The resource types `anthropic_workspace`, `anthropic_beta_workspace`, `anthropic_telemetry_destination` and `anthropic_beta_telemetry_destination`, along with their data sources, began working with this setting:

```hcl
platform = "google_cloud"
```